Enterprise-tier automated response in Anthropic's Zero Trust for AI agents guide adds automatic containment for high-confidence threats: suspicious agent sessions are terminated and credentials are revoked pending investigation. The Advanced tier above it uses orchestrated response playbooks with graduated escalation. Organizations at that level deploy SOAR (security orchestration, automation and response) capabilities for automated investigation and response, graduate their responses by threat severity, and coordinate containment across multiple systems.